A set of documents that must be summarized before a morning meeting is a job with a finish time, where total duration is what matters. If the tasks don't depend on each other, the Claude API calls can run concurrently, or each request can carry several items. Both are agent-loop efficiency levers. Expect rate limits to become the bound, and note that grouping items alters the input Claude reads.